To collect written feedback from colleagues directly on a page that Claude Code published to claude.ai (an artifact), give them permission to comment. Open the artifact in your browser, select **Share** in the header, and assign the people in your organization the role named **Commenter**. If you also want Claude to go through their comments and answer them, check your version first: reading and replying to artifact comments is supported from Claude Code v2.1.221 onward.